`meeting:update:in_meeting_controls` is the Zoom granular OAuth scope for using in-meeting controls, and `meeting:read:token` is the scope for getting a meeting's token. Both sit in the In-Meeting Features table of the scopes reference in the Zoom plugin for Claude, where each has `:admin` and `:master` variants. The same table gives `meeting:read:local_recording_token` for getting a meeting's join token for local recording, and lists `:admin` as its only suffixed variant.